Claude's Marketing plugin is among the pre-built role plugins from Anthropic. To customize it, connect your CMS and analytics, share your audience segments, channel mix, and style guide, and reference your brand guidelines and past campaigns that performed. With those inputs written into its skills, `/campaign-plan` builds briefs for your audiences and channels, and `/draft-content` writes in your voice for your formats.